`docker compose up -d` followed by a restart reruns the migration that risk detection needs on a Docker Compose self-hosted Claude Managed Agents server:

```
docker compose up -d
docker compose restart cma-server
```

Run the `up` command only in a terminal with no `ANTHROPIC_`, `CMA_`, `SSL_CERT_`, or proxy variables set. Use the same `COMPOSE_FILE` value or `-f` options that started the stack.